**Q: Two of the sample replies in the AcmeBot prompt for Claude trail off with "..." and my teammate thinks they need finishing. Must every expected response be written out in full?**

No. A scenario guideline, meaning a situation paired with the reply you expect, can supply just the opening words. The AcmeBot enterprise chatbot example does that twice. Best-practice questions get "Per ISO/IEC 25010, we prioritize..." and an unclear document gets "To ensure accuracy, please clarify section 3.2...".

A complete sentence works too. For questions about the IP of AcmeTechCo, the bot's company, the example gives the whole reply: "I cannot disclose TechCo's proprietary information."

Both styles appear in one list in that Claude role prompt, so your own guidelines can mix reply openings with finished sentences.